**Briefing: the AWS API MCP Server in the Claude marketplace**

The AWS API MCP Server has a listing in the Claude marketplace on claude.com, at https://claude.com/marketplace/plugins/aws-api-mcp-server. The listing carries an "Add to Claude" link, which opens in a new tab.

**Purpose.** The server lets AI assistants manage AWS resources, and it does so by means of AWS CLI commands. CLI stands for command-line interface, so these are the text commands used to operate AWS. The listing words the capability for AI assistants in general, while the link on the page is the way to add the server to Claude in particular.

**Scope.** In the words of its marketplace listing, the server "acts as a secure bridge, enabling creation, updates, and management across all AWS services." Three kinds of work are named there: creating, updating and managing. The reach is given as all AWS services, with no narrower subset singled out. Both the word "secure" and the claim of full coverage are the listing's own description of the server.

**Tools.** An MCP (Model Context Protocol) server offers named tools that an assistant can call. The AWS API MCP Server provides two of them:

- `suggest_aws_commands`
- `call_aws`

Both names are written in lowercase with underscores between the words, and the marketplace listing shows them in that order under the heading "Tools."